**Where a forward proxy's IP ranges and port end up in the chart**

Where should an HTTP forward proxy's IP ranges and port live once a running Claude Enterprise MCP tunnel on Helm has switched over to it? They belong in the Anthropic rule, `networkPolicy.egress.anthropic`, set in `values.yaml` after every pod is confirmed to use the proxy. The earlier listing of the proxy was only a stopgap, so it is removed in the same change. Remove that one item and keep the rest of `networkPolicy.egress.mcpServers` intact.